An agent can work with MongoDB data without ever holding the database credential if the responsibilities are split. The developer's application owns the connection to MongoDB Atlas, while Anthropic hosts the agent loop and the sandbox. With that split, the credential stays out of both the agent's context and its sandbox. This is the division of labor in the Claude Cookbook recipe "Fraud Review Agent with MongoDB Atlas and Claude Managed Agents", where Claude Managed Agents is the Anthropic-hosted half.